**Reusing a VPC and naming the right role in the re:Invent 2025 agent demo**

A new VPC is what the CDK stack of Anthropic's riv2025-long-horizon-coding-agent-demo creates if nobody tells it which existing one to use, and the onboarding guide of that archived repository warns against letting this happen. The deploy-time setting that prevents it is the `vpcId` context variable. The stack also has to be given the role name `claude-code-agentcore-role`, and no other value is allowed by the guide. That name goes in the required context variable `agentCoreRoleName`.